**Q: For an organization that needs HIPAA, when does that get set up relative to a Claude Desktop migration to Claude Enterprise, and does it change what comes over?**

Make the organization HIPAA-ready before users first sign in to Claude Enterprise. It does narrow the migration from Claude Desktop on a cloud provider. A HIPAA-ready organization migrates none of these:

* skills
* local MCP servers
* extensions
* plugins
* plugin marketplaces

Its users also see no instructions or **Notes from Cowork** to add in **Settings > Privacy > Import**. Memory is an exception to keep in mind: where Anthropic has turned on the migration of memory, Claude still copies memory into Claude Enterprise on the same computer, and tasks there can send those notes to Anthropic.